**Retrospective: four corrections to our first latency report**

Our team ran a measured latency search on a ticket-summarizing workload built on the Claude API, testing many changes against our eval. The first draft of the report needed four fixes.

**1. We showed only the winners.** The report follows the "What to hand back" skeleton from the latency-optimization guide, and in a measured search the results part carries a plot or table of every configuration. A configuration is one combination of model, effort and thinking. We added the full table and placed the options table, which lists each lever we looked at, as the account of what was tried.

**2. We divided by the wrong baseline.** A pass runs several configurations over the same tasks, interleaved, with the baseline (our current setup) among them. The draft compared a lever from a later pass with the baseline from an earlier one. The column `Result: seconds, quality, cost` takes the ratio to the baseline of the same pass, with its interval, followed by quality and cost per task.

**3. We treated "measured" as praise.** Only kept diffs had that tag in the draft. The tag records that a change has met the eval, whatever the verdict. Two dropped changes and one can't-tell change had all been through the eval, so they were retagged "measured".

**4. Early eliminations had vanished.** Nobody could see what our first pass had cut. That record belongs in an added section called "combinations by configurations", where combinations are sets of changes switched on together. It now states what the first pass dropped, the number behind each drop, and what was left out.